`scvi.model.SCANVI.from_scvi_model` initializes a scANVI model from an already trained scVI model, and the scvi-tools integration reference in Anthropic's bio-research plugin marks this route as recommended. scVI is trained first with `max_epochs=200`. The call then names the cell type label column and the category for unlabeled cells, and fine-tuning needs fewer epochs.

```python
scvi_model.train(max_epochs=200)

scanvi_model = scvi.model.SCANVI.from_scvi_model(
    scvi_model,
    labels_key="cell_type",
    unlabeled_category="Unknown"
)

scanvi_model.train(max_epochs=50)
```